**Do the Claude Desktop controls in Organization settings apply to the computer or to the person?**

*So here's my situation: a teammate uses Claude Desktop on a work laptop, sometimes with our org account and sometimes with a personal one. Do our owner's restrictions, like blocked extensions, cover both?*

The Claude Desktop controls that Enterprise plan owners set in Organization settings (beta) follow the account. They apply when your teammate uses the organization account and don't apply to a personal account. The app must also be Claude Desktop 4.29.0 or later. Personal accounts can be blocked separately: "Limit Claude Desktop to allowed organizations (shadow IT)" blocks them after a member signs in, though anyone using the computer can remove that block, while `forceLoginOrgUUID` set through MDM blocks them before anyone signs in.